Within the Claude Enterprise Analytics API, the cost and usage endpoints are marked legacy. They authenticate with an Analytics API key and are open to Claude Enterprise (claude.ai) organizations. Claude Console (Claude Platform) organizations cannot call them. The same Analytics API key type also works for Claude Enterprise organizations with the Usage and Cost Analytics API, which is in beta.